**Shrinking a conversation on the client**

An application may shorten a long transcript before resending it: it truncates the history, compacts it in its own code, trims tool results from old turns, or lets a size cap remove media. With Claude Fable 5.1, Claude Mythos 5.2, Claude Haiku 5.5 and the other preserved-thinking models, all four alter messages that were already sent. The Claude API matches those messages against the record in each later `thinking` block's `signature`, and the match no longer holds. Each of these techniques is therefore an edit to earlier turns and a preserved-thinking break.